The recommended replacement is the model Anthropic names when it deprecates a Claude model, but it is not the only permitted destination. Usage can move to that replacement or to another active model, meaning one that is fully supported and recommended. Either way, all usage has to move before the retirement date, since requests fail once the model is retired. Thorough testing with the new model well before that date helps measure its performance on the developer's own tasks.